# Worked example: thumbnails in an MCP-app picker

Suppose an MCP server returns a list of items, each with a `thumb` URL on an external CDN, and an MCP-app widget (in-chat UI that the host runs in a sandboxed iframe) displays them. Pointing `<img src>` at the CDN yields broken images. Anthropic's `build-mcp-app` skill attributes this to Content Security Policy `img-src` defaults together with the referrer policies many CDNs enforce.

The skill moves the fetch to the server. Its helper downloads each image and encodes it as a `data:` URL that travels in the tool result payload:

```ts
async function toDataUrl(url: string): Promise<string | undefined> {
  try {
    const res = await fetch(url, { signal: AbortSignal.timeout(5000) });
    if (!res.ok) return undefined;
    const buf = Buffer.from(await res.arrayBuffer());
    const mime = res.headers.get("content-type") ?? "image/jpeg";
    return `data:${mime};base64,${buf.toString("base64")}`;
  } catch {
    return undefined;
  }
}

// in the tool handler
const inlined = await Promise.all(
  items.map(async (it) =>
    it.thumb ? { ...it, thumb: await toDataUrl(it.thumb) ?? it.thumb } : it,
  ),
);
```

Consider three items. The first loads normally and takes its MIME type from the response's `content-type` header. The second arrives without that header, so `image/jpeg` is used. The third trips the `AbortSignal.timeout(5000)` limit, the helper returns `undefined`, and the `??` operator keeps the original URL. That leftover link is the reason the skill adds `referrerpolicy="no-referrer"` to the `<img>` as a fallback.

Dark mode can still hide correctly inlined images. If the thumbnails use `mix-blend-mode: multiply`, they vanish in the dark theme, so the skill's CSS resets the blend mode whenever the root element carries a `dark` class:

```css
:root.dark .thumb { mix-blend-mode: normal; }
```